Two developers at a transit agency sit side by side. Elena works with Claude from her terminal, hasn't updated in months, and suddenly can't send messages. Her neighbor, whose session is signed in through Claude Desktop, has no trouble.

The cause is a breaking change in release 2026.11.12.1 of Claude for Government. It set the minimum version of the Claude Code command-line tool that the gateway accepts to 2.1.308. Members on an older version can't send messages until they update. Sessions signed in through Claude Desktop are the exception, which is why her neighbor isn't blocked.

Elena needs Claude Code 2.1.308 or later. If her organization's **Config** page has a **Claude Code** section and **Block automatic updates** is on, `claude update` has installed nothing since release 2026.11.24.1, and new versions are distributed with a package manager.